A QA engineer is testing one new MCP server, but each Claude Code launch also brings in servers from the repository, his home directory, and a plugin. He wants a run with only the server under test.

In the Claude Code CLI, `--strict-mcp-config` skips the MCP servers configured in places such as `.mcp.json`, `~/.claude.json`, or a plugin. Claude Code loads the servers passed with `--mcp-config` instead, so he puts his server in its own file and runs:

```bash
claude --strict-mcp-config --mcp-config ./mcp.json
```

One extra server may still appear. Claude Code can load the built-in `claude-artifacts` server, which Claude uses to publish artifacts, unless artifacts are turned off for the session. A setup with a managed MCP file (`managed-mcp.json`) is a separate case, so he should check how the flag behaves there before relying on it.